Bursty traffic with long quiet periods can outlast a pre-warmed prompt cache on the Claude API. If a service sends its `max_tokens: 0` pre-warm after a deploy and the first user arrives half an hour later, a default entry has already lapsed, because the cache's time to live covers pre-warmed entries too. Two approaches bridge the gap. One repeats the pre-warm at least every 5 minutes on the default cache. The other switches to the 1-hour TTL with `ttl: "1h"`.